A school-timetabling agent on `claude-opus-5-6` passes its tests, yet real users hit the Claude API error "The block is bound to a different conversation". The fixtures are all simple back-and-forth exchanges.

That error is a prefix check failure: content before a thinking block changed after Claude produced the block. Plain turns never reach the code that makes such changes, so the fixtures miss it. The developer should add sessions that:

- compact the conversation
- add tools late, such as a room-lookup tool midway through
- change instructions
- switch models
- resume a saved conversation

Each request in those sessions sends the beta header `thinking-binding-controls-2026-08-01` and sets `thinking.block_binding.prefix_mismatch_behavior` to `"error"`, so an edit made by the code surfaces as a 400 and fails the build. The prompts need to make Claude think, because a session without thinking blocks proves nothing.